Assuming that Anthropic will need a listing of stored files, a developer at a ferry operator starts writing a nightly job for the bucket behind a Claude-based timetable assistant. No such job is needed.

The Terraform file for a customer-held Amazon S3 bucket with Enterprise Frontier Safeguards (EFS) configures four S3 Inventory reports. Each runs daily, in Parquet, includes all object versions, and is delivered to the same bucket:

| Inventory | Covers | Destination prefix |
|---|---|---|
| `anthropic-slab` | `slab/` | `inventory` |
| `anthropic-media` | `media/` | `inventory` |
| `anthropic-safeguards-slab` | `safeguards-data/slab/` | `safeguards-data/inventory` |
| `anthropic-safeguards-media` | `safeguards-data/media/` | `safeguards-data/inventory` |

The bucket policy statement `S3DeliversInventoryReports` lets `s3.amazonaws.com` call `s3:PutObject` on those two destinations. It applies only when `aws:SourceAccount` is the bucket's account, `aws:SourceArn` is the bucket's ARN, and `s3:x-amz-acl` is `bucket-owner-full-control`. Anthropic's `maintenance` role reads the reports.